# Reference map: Claude API paths and what each one is for

All paths below sit under `https://api.anthropic.com`. Three of them share the `/v1/messages` prefix and deal with messages. The others each name a resource.

| Path | API | Use it to |
| --- | --- | --- |
| `POST /v1/messages` | Messages | Send messages to Claude for conversational interactions |
| `POST /v1/messages/batches` | Message Batches | Process many Messages requests asynchronously at 50 percent lower cost |
| `POST /v1/messages/count_tokens` | Token Counting | Count a message's tokens before sending, to manage costs and rate limits |
| `GET /v1/models` | Models | List available Claude models and their details |
| `POST /v1/files`, `GET /v1/files` | Files | Upload and manage files for use across multiple API calls |
| `POST /v1/skills`, `GET /v1/skills` | Skills | Create and manage custom agent skills |

Three further APIs are in beta, and access to beta features goes through beta headers. They serve Claude Managed Agents, Anthropic's managed agent infrastructure.

| Path | API (beta) | Use it to |
| --- | --- | --- |
| `POST /v1/agents`, `GET /v1/agents` | Agents | Define reusable, versioned agent configurations |
| `POST /v1/environments`, `GET /v1/environments` | Environments | Configure sandbox templates for agent sessions |
| `POST /v1/sessions`, `GET /v1/sessions/{id}/events/stream` | Sessions | Run stateful agent sessions in managed cloud sandboxes |

Two pairs are easy to mix up. Skills and Agents both concern agents, yet only the Agents API is in beta, and it holds agent configurations while the Skills API holds skills. Messages and Message Batches both handle Messages requests, and the batch path is the asynchronous, high-volume one.